**Q: `default_config` versus `configs` in the Managed Agents toolset: what goes where?**

In the Claude Managed Agents `agent_toolset_20260401` toolset, `default_config` holds settings for the toolset as a whole, such as `enabled` and `permission_policy`. The `configs` list addresses individual tools, each entry identifying its tool by `name`. Here is the entry you would put in the `tools` list of `client.beta.agents.create` in the Anthropic Python SDK:

```python
toolset = {
    "type": "agent_toolset_20260401",
    "default_config": {"enabled": True, "permission_policy": {"type": "auto"}},
    "configs": [
        {"name": "web_fetch", "enabled": False},
        {"name": "web_search", "enabled": False},
    ],
}
```

The default turns the toolset on under the `auto` policy, and the two named entries turn `web_fetch` and `web_search` off. Note that `default_config` is one dict, while `configs` is a list of dicts.